**eDiscovery flow with the Compliance API**

A typical eDiscovery flow with the Claude Compliance API has three steps. First, list the users of one or more organizations with the List organization users endpoint. Second, filter that list against your own external records. Third, feed the resulting user IDs, which have the form `user_...`, into chat and project queries to retrieve material for the selected people.